**The Claude Enterprise IP allowlist**

Claude Enterprise organizations get an IP allowlist of their own, available in beta. It permits access to the apps it covers only from specific IP ranges, so an attacker who steals a user's sign-in finds it much harder to use. Setup is open to owners and primary owners. The list applies to everyone in the organization, and that includes the owners themselves.